A developer at a recipe startup has a Claude-powered feature that turns fridge photos' ingredient lists into dinner ideas. She judges prompt changes by pasting three favorite inputs into a notebook and reading the answers, and now she wants to raise quality systematically over several rounds.

The `/claude-api hillclimb` flow is built for this. Hill-climbing means running an eval, reading the failures, changing something in the codebase, and running again until the score stops moving or the budget runs out. The flow has a hard prerequisite, though: a runnable eval script. That is a program launched from the command line that exercises the app against a fixed set of prompts and prints a score. Her notebook habit does not qualify. Once a script exists, the flow asks for its command and for the location where it writes per-case results.